A marketing lead at a small online furniture shop wants Claude to help her make sense of how visitors behave on the site, and she is browsing for a ready-made package of skills instead of writing her own instructions. The Claude marketplace lists a plugin that fits: Microsoft Clarity Skills - Automations.app. Automations.app made it, and the listing describes it as a bundle of 14 practical Microsoft Clarity Agent Skills.

The listing places the plugin in two categories, Product and Websites, which match her work on the shop's pages. To get it, she opens the listing on claude.com and selects the "Add to Claude" button, which opens in a new tab. The same page has a "What's included" list that describes individual skills such as clarity-audit-brief and clarity-click-heatmaps.